On Claude Platform, prompt caching optimizes API usage by letting the API resume from a specific prefix, the opening stretch of a prompt. For repetitive tasks, and for prompts whose elements stay consistent between requests, the savings in processing time and cost are significant. Four kinds of workload benefit most: prompts that include many examples, prompts with large amounts of context or background information, repetitive tasks that share consistent instructions, and multi-turn conversations that run long.